# Decision Guide: Which Project File Held What in Claude Code 0.2

By May 2025, three project files each had a distinct job in Claude Code. The questions below show which file matched which need, with the version that made it possible.

**Did the team want common permission rules?** The file was `.claude/settings.json`. Version 0.2.67 (April 17, 2025) allowed shared project permission rules to be saved there. A related option, `--disallowedTools`, arrived in version 0.2.82 (April 25, 2025). That release also renamed tools for consistency, for instance `View` to `Read` and `LSTool` to `LS`, so tool names differed before and after it.

**Did the team want the same MCP (Model Context Protocol) servers in the repository?** The file was `.mcp.json`. Version 0.2.50 (April 2, 2025) introduced a "project" scope for adding servers to such files and committing them. The name could mislead, because version 0.2.49, dated the same day, had just changed the old "project" scope to "local" and the old "global" scope to "user".

**Did the project need additional files loaded at launch?** The file was `./CLAUDE.md`. From version 0.2.107 (May 9, 2025), CLAUDE.md files could import other files. A line of this form in `./CLAUDE.md` loaded the named file on launch:

```markdown
@path/to/file.md
```

**Was it a quick note to remember?** Version 0.2.54 (April 2, 2025) offered a shortcut from the prompt itself: a message starting with `#` added to Memory.

| Need | Mechanism | Version |
|---|---|---|
| Shared permission rules | `.claude/settings.json` | 0.2.67 |
| Committed MCP servers | `.mcp.json`, "project" scope | 0.2.50 |
| Extra files at launch | `@` import in `./CLAUDE.md` | 0.2.107 |
| Quick Memory entry | Message starting with `#` | 0.2.54 |